**I've never had a job before, and my roommate just wants something extra on weekends. Is the Snagajob plugin for Claude meant for people like us, or for people after full-time work?**

It's meant for both of you, and for full-time job seekers too. According to its listing in the Claude marketplace, the Snagajob plugin serves people looking for a first job, a side gig or a full-time hourly role. Your search falls under the first of those, and your roommate's extra weekend work is a side gig. The common thread is the type of work: the plugin searches hourly and part-time jobs on Snagajob, and the full-time positions that its listing mentions are hourly ones.